Before investing in an integration, Grace, a solutions architect at an insurance broker, wants a quick terminal test that shows one Claude project's labels. She has a project ID and an organization-level Admin API key with the `read:project_tags` scope.

A single curl call to Get Project Tags in the Claude Admin API, in beta for eligible Claude Enterprise organizations, is enough:

```bash
curl https://api.anthropic.com/v1/organizations/apps/projects/$CLAUDE_PROJECT_ID/tags \
    -H 'anthropic-version: 2026-10-21' \
    -H 'anthropic-beta: ce-project-tags-2026-10-09' \
    -H "Authorization: Bearer $ANTHROPIC_API_KEY"
```

Grace sets `CLAUDE_PROJECT_ID` to the project's ID and `ANTHROPIC_API_KEY` to her key. The `anthropic-version` header is optional for this endpoint, so she may drop that line. The `anthropic-beta` line has to stay, since a request without it returns `404`.